`migration/inventory.<category>.tsv` is the shard file that each classifier agent writes when the gap inventory step of Anthropic's Claude Code Migration Kit fans out to parallel work. Because every classifier has its own shard, parallel agents never contend on one file. At the end, the orchestrator merges the shards, removes duplicates using (file, symbol, source_construct) as the key, and sorts the rows deterministically. Deduplicating on that key means a partial write costs nothing on retry.